One Friday, a product lead at a fitness app company owes a status report to the vice president and another to her developers, and her draft is a single 900-word essay listing tasks. The stakeholder-update skill in Anthropic's product-management plugin generates updates tailored to audience and cadence, and is invoked this way, with the update type and audience as arguments:

```
/stakeholder-update $ARGUMENTS
```

The skill tells Claude to keep updates scannable, using bold for key points and bullets for lists. The executive version should be under 300 words and framed in terms of outcomes and goals, not activities and tasks. The engineering version can be longer but should still be structured for skimming. The reasoning is to match length to the audience's attention: executives get a few bullets, and engineering gets the details it needs.